A careful research analyst spots an extra script in a tutorial folder and wonders whether she must run it before downloading anything. In the knowledge-wiki quickstart from anthropics/claude-quickstarts, the script is `build_manifest.py`, and it is optional. All five manifests, one for each tier or document set, ship with the folder, so nothing else is needed before the fetch. The script is a refresh from EDGAR: it rewrites the manifests for `quickstart`, `mini`, `standard` and `full`, and never the one for `core`. If she plans to use `core`, it changes nothing for her. If she wants a refreshed manifest for another tier, the order matters. The quickstart's `skill.md` says to run it before `fetch_data_room.py`, if at all, and not after.